Finding out when an RBAC (role-based access control) Role came into being, or when it was most recently updated, takes one lookup in Terraform. Both times come back as datetime strings in RFC 3339 format: the creation time in `created_at` and the latest update time in `updated_at`. These two read-only attributes belong to `anthropic_rbac_role`, a data source of the Anthropic Terraform provider.